**`idle_prompt`, `auth_success` and `elicitation_dialog` in Claude Agent SDK sessions**

`idle_prompt`, `auth_success` and `elicitation_dialog` are examples of Claude Code notification types that don't trigger a `Notification` hook in Claude Agent SDK sessions. Claude Code emits them from interactive UI, and SDK sessions don't run that UI. The types that do run the hook in an SDK session are `elicitation_complete`, `elicitation_response`, `plugin_notification` and `permission_prompt`, the last requiring TypeScript Agent SDK v0.3.233 or later, or Python Agent SDK v0.2.139 or later.